A design agency keeps each client project in its own Claude Platform workspace. A developer has made a federation rule for the workspace of a brewery client and wants the new tunnel to end up there instead of in the organization's default.

With programmatic access for MCP tunnels on Claude Platform (research preview), the setup component uses the default workspace unless told otherwise. Whenever the federation rule is scoped to a workspace other than the organization's default, `ANTHROPIC_WORKSPACE_ID` has to be set along with the other identifiers:

```bash
export ANTHROPIC_FEDERATION_RULE_ID=fdrl_...
export ANTHROPIC_ORGANIZATION_ID=00000000-0000-0000-0000-000000000000
export ANTHROPIC_WORKSPACE_ID=wrkspc_...
```

The choice also determines placement. If `TUNNEL_ID` is unset and the setup component creates the tunnel, the tunnel is created in the workspace that setup uses, which here is the brewery client's.